# Exercises: predict what the fallback retry sends

The beta refusal fallback middleware in the Claude SDKs resends a refused request (`stop_reason: "refusal"`) once per entry of a fallback list, in order. Assume a non-streaming request that sets `speed`, and this list:

```json
[
  {"model": "claude-opus-5", "speed": null},
  {"model": "claude-sonnet-5-5"}
]
```

**1. Does the first retry include `speed`?** No. A field set to `null` is removed, and `model` is replaced because the entry gives it a value.

**2. Does the second retry include `speed`?** Yes. Every retry begins from the original request, so the first entry's removal doesn't carry over, and an omitted field keeps the request's value. The same replace, remove and keep rules apply to each `output_config` subfield.

**3. What if a fallback model doesn't support that `speed`?** That model returns its 400 error. The middleware adjusts nothing for the fallback model, so `speed` and effort level should be set on the entry.

**4. The request has `thinking: {"type": "between_tools"}`. What is sent?** This is the exception: it becomes `disabled`, unless the entry's own `thinking` applies.

**5. The request omits `thinking` and falls back to Claude Opus 4.8. Does the model think?** No. The fallback model's default applies, and on Claude Opus 4.8 that is no thinking. Sending `{"type": "adaptive"}` on the request keeps it.

**6. Can the list name a model outside the permitted fallback models?** It can name any model and has no length limit, but such a model answers at the normal price with no credit.

**7. What does `[]` do?** It turns the middleware off.

For streaming, TypeScript, C#, Java and Ruby apply only an entry's `model` and `speed`.